**A model group is absent from my workspace's rate limit list. That means the workspace is unlimited for it, right?**

No. By default, the workspace list endpoint of the Claude Rate Limits API returns only overrides, meaning values set specifically on that workspace. An absent group has no override, so the organization-level limit is inherited. To view inherited values, query the organization endpoint or add `include_inherited=true`, shown here in Python:

```python
client = anthropic.Anthropic()

rate_limits = client.organization.workspaces.rate_limits.list(
    "wrkspc_01JwQvzr7rXLA5AGx3HKfFUJ",
    include_inherited=True,
)
```

With that flag on, absence means something narrower. The group either doesn't apply to the workspace, or the organization has no limit set for it.